# Worked example: starting a Managed Agents project from Claude Code

A developer wants a research agent on Managed Agents and works in Claude Code 2.1.290, released October 5, 2026. That version added a `managed-agents-onboard` subcommand to the `claude-api` skill, in two forms.

**Step 1: choose the starting point.** The developer knows of a Console quickstart template named `deep-researcher`. Passing a quickstart name builds that template with the `ant` CLI:

```text
/claude-api managed-agents-onboard deep-researcher
```

Had the developer found a web page describing a Managed Agents pattern, the other form would fit. It takes the page's address and sets up the pattern as `ant apply` files:

```text
/claude-api managed-agents-onboard <url>
```

**Step 2: know the skill's example conventions.** The same release changed the Managed Agents examples in the `claude-api` skill. They began turning off the web tools unless the agent needs them, and they began using the `auto` permission policy. The developer therefore decides deliberately whether this agent needs web tools, and for a researcher that reads the web it does.

**Step 3: review the changes.** The developer runs `/code-review` at medium effort on Opus 5.5. In 2.1.290, medium effort began to report cleanup findings and CLAUDE.md conventions findings as well, on models without tuned review settings. Opus 5.5 and Sonnet 5.5 were both named among those models, so on either one the review can flag code that departs from the project's CLAUDE.md conventions.